**Q: Does the Anthropic Java SDK have anything for async tools? I'm on 3.18.0 and can't find it.**

Version 3.18.0 predates it. Async tools arrived in version 3.19.0 of the Anthropic Java SDK (anthropic-sdk-java), released on 2026-12-09. That release introduced three pieces for the feature:

- a `status` on tool results
- a tool named `wait_20261101`
- `capabilities.async_tools`

If your code needs to refer to any of those three, upgrade to 3.19.0 or a later version. The same release also extended the feature to Managed Agents, where sessions and deployments gained `async_tools`.